**No bill or no interruption after a bad credit token**

A refused Claude request can be retried on another model with a fallback credit token (beta), and that token may fail a check. The developer decides in advance which result is acceptable. If paying the normal price in exchange for a response is fine, the redemption mode to choose is `best_effort`. If the call should stop with a 400 error and cost nothing, so that the application can react first, the mode is `strict`.